Setting targets for a multi-email campaign requires expected figures to measure against. Expected ranges for open, click-through, conversion and unsubscribe rates are laid out for onboarding, lead nurture, re-engagement and win-back sequences in a table that Claude is instructed to draw on, with adjustments for industry and audience whenever the user has given that information. That table and instruction belong to the email-sequence skill, part of Anthropic's Marketing plugin in anthropics/knowledge-work-plugins.